**Does GitHub Codespaces keep my Claude Code login on its own?**

*I figured Codespaces saves everything, since I stopped mine overnight and Claude Code was still signed in. So I can skip the volume setup people use for local dev containers, right?*

Only partly. In GitHub Codespaces, Claude Code's `~/.claude` directory survives stopping and starting a codespace, which is what you saw. Rebuilding the container clears it, though. So the persistence setup for local dev containers applies in Codespaces too: mount a named volume at `~/.claude` and set `CLAUDE_CONFIG_DIR` to the same path in `devcontainer.json`. With `remoteUser` set to `node`:

```json
"mounts": [
  "source=claude-code-config,target=/home/node/.claude,type=volume"
],
"containerEnv": {
  "CLAUDE_CONFIG_DIR": "/home/node/.claude"
}
```

Use your own `remoteUser`'s home directory if it isn't `/home/node`.